The monthly usage statement for a furniture-assembly help bot has never been opened by the engineer who runs its Claude evals. Her results look plausible, so she sees no reason to involve billing.

Plausible results do not prove which model produced them. A score served by the wrong model measures nothing, and a silent substitution may not surface anywhere except in the `model` value of the response. The main defense is to read `model` from each response and assert it on every call, allowing only documented alias-to-snapshot resolution and failing the attempt on any other mismatch.

The statement offers a second safeguard. Where the provider exposes usage or billing records, she should cross-check the eval's aggregate against them once. This comparison is of totals for the eval, and it adds to the per-call assertion instead of replacing it.